**`GET /v1/organizations/plugins`: a page may be empty mid-list**

`GET /v1/organizations/plugins`, called List plugins, lists the plugins of a Claude Enterprise organization through the Plugins API. One of its pages can hold fewer than `limit` rows, or none, while the `next_page` cursor is still set, so such a page is not always the last. The list iterators of every SDK except PHP keep requesting pages in that case, as does the CLI unless run with `--format raw`. PHP and cURL code requests each page itself and sends `next_page` as `page`.